Enterprise Frontier Safeguards (EFS) for customer traffic (beta) has setup steps that depend on the platform. The main steps are written for Claude Platform. Amazon Bedrock has its own steps, and so does Claude Models on Google Cloud (Google managed). Claude Models on Google Cloud (Anthropic managed) and Claude Platform on AWS both follow "Setup on other platforms." On any other platform where EFS can be offered, a company contacts its cloud provider's account team.